**Config file wants a workspace ID for Claude Platform on AWS. Is that my AWS account number?**

No, it's a separate value. A Claude Platform on AWS workspace ID has the prefix `wrkspc_` followed by an alphanumeric identifier, so anything lacking that prefix is the wrong value.

You get one by creating a workspace, which the AWS Console prompts you to do after your Anthropic organization setup is complete. To look up the ID later, open **Workspaces** on the **Claude Platform on AWS** service page in the AWS Console, or find it in the Claude Console. Inference and resource requests also carry an `anthropic-workspace-id` header.